# Runbook: Maintaining Billing Settings in the Claude Console

This runbook covers three routine jobs for an organization that pays for the Claude API with prepaid usage credits. Each one starts on the Claude Console Billing page, platform.claude.com/spending/billing. Auto-reload, which two of the jobs concern, is the setting that buys credits automatically when the balance falls below a chosen threshold.

## Job 1: Replace the payment card

Log in with an Admin or Billing role. Next to the current payment method there is a pencil icon; click it to open the "Update payment method" modal. Fill in the new card details and finish with "Update."

## Job 2: Change the auto-reload amounts

Go to the Credit balance section. The button there reads "Manage auto-reload" when the feature is on and "Set up auto-reload" when it is not. Two fields define the behavior:

- **"When credit balance reaches"** holds the balance that triggers a purchase.
- **"Bring credit balance back up to"** holds the balance that the purchase restores.

Save with "Update" for existing settings, or "Turn on" for a first setup.

**Warning:** Compare the new minimum with the current balance before saving. If the balance is at or below that minimum, the button becomes "Update and purchase" (or "Turn on and purchase"), and the organization is charged immediately for the amount that brings the balance up to the target, plus applicable taxes. Raising the minimum from $50 to $200 while holding $120 produces this outcome.

## Job 3: Disable auto-reload

Click "Manage auto-reload" and then "Turn off." A second click on "Turn off" confirms the change.